**Finding what still needs a decision**

Each morning Hana, an IT operations administrator, wants a short list of the asks for more Claude budget that nobody has answered yet. Her current report mixes them with older ones that were already accepted or turned down.

The Claude API's List Spend Limit Increase Requests endpoint, in the beta organization part of the API reference, has a filter for this. The optional query parameter `status[]` on `GET /v1/organizations/spend_limit_increase_requests` is an array of `BetaSpendLimitIncreaseRequestStatus` values. Three values exist: `"approved"`, `"denied"` and `"pending"`. Hana needs the last one:

```
GET /v1/organizations/spend_limit_increase_requests?status[]=pending
```

Her report was mixed because omitting `status[]` returns requests of all statuses. For a separate review of settled requests, she can put both `approved` and `denied` in the array.